Finding and exploiting software vulnerabilities takes resources, time and skill, and Anthropic has said that AI models are rapidly lowering the requirement for all three. The company made that case in an announcement and in a technical blog post published with it. The announcement introduced an effort, which Anthropic described as urgent, to direct the strong cybersecurity capabilities of its newest frontier model at the time, Claude Mythos Preview, toward defense. Anthropic named the effort Project Glasswing.